A phone repair shop refunds failed repairs once the owner agrees. Its Python agent on the Claude API asks the owner through an async tool, whose result can arrive much later than the call, and the developer wants early refund attempts turned away. This function runs when Claude calls the `issue_refund` tool:

```python
# Your approval system fills this store. Nothing in the conversation can write to it.
approved_refunds: set[str] = set()


def issue_refund(refund_id: str) -> dict[str, str]:
    if refund_id not in approved_refunds:
        return {
            "status": "failed",
            "content": f"Refund {refund_id} has no approval on record. Nothing was paid.",
        }
    # Your payment code goes here. Pay each refund only once.
    # Take the amount and the payee from your own record of the refund.
    return {"status": "completed", "content": f"Refund {refund_id} is paid."}
```

The approval system alone fills `approved_refunds`. An ID missing from the set yields `"failed"`, with content saying that no approval is on record and nothing was paid. An approved ID yields `"completed"`. The agent loop puts the returned `status` and `content` in the call's `tool_result` block.